Automated safety monitoring is the purpose of one category of data that Anthropic writes to a customer-owned bucket under Enterprise Frontier Safeguards, a beta feature. That category covers prompts, responses, and model reasoning, and Anthropic's format encrypts it. Owning the bucket doesn't make the contents readable to your team. The name of this encrypted category is Sealed Safety Data.